**Q: Since Google Cloud supports Mythos models for programmatic tool calling, my Claude Mythos Preview prototype should port straight over from the Claude API, right?**

Not with that model. Claude Models on Google Cloud (Anthropic managed) lists Claude Mythos 5.2, Mythos 5.1, and Mythos 5 for programmatic tool calling, but not Claude Mythos Preview. The Claude API is the one platform where Mythos Preview is listed for this feature, which lets Claude call your tools from code in a code execution container via the Messages API. Microsoft Foundry (hosted on Anthropic) and Claude Platform on AWS don't list Mythos Preview for it either. You can keep the prototype on the Claude API, or switch to a model that your target platform lists.